**"The same request again": one rebuild option after a fallback**

Repeating the same request is one of two ways to rebuild a Claude API message thread (beta) after a fallback model answers. The new create request holds the full conversation and keeps `model`, `fallbacks` and every other parameter as they were, which matches what the SDK thread helper does. The new thread is stored only when the model you requested replies. Another fallback reply means doing it again next turn. Sticky routing, which might send such requests straight to the fallback model, could have you uploading the full conversation each turn.